**How to prepare a Python machine for Claude on Amazon Bedrock (`bedrock-runtime`)**

The `bedrock-runtime` endpoint of Amazon Bedrock exposes Claude models through two AWS APIs, `InvokeModel` and `Converse`, and uses AWS event-stream encoding. Working with it is a little different from working with the Claude API directly, beginning with AWS credentials. These steps assume that you have an AWS account and have configured programmatic access.

1. Install the AWS CLI. Version `2.13.23` is the minimum, and anything newer is fine.
2. Supply credentials. Either run the AWS configure command, or open **Command line or programmatic access** in your AWS dashboard and follow the directions in the modal window that appears.
3. Confirm that the credentials work:

```bash
aws sts get-caller-identity
```

4. Install a client library. Python developers have two options.

The first is Anthropic's Python SDK with its Bedrock extra:

```bash
pip install -U "anthropic[bedrock]<2"
```

The `<2` bound keeps the SDK on the last major version released before API version `2026-10-21`. That matters for Claude models numbered 4.6 or lower, which don't support that API version on Bedrock.

The second option skips Anthropic's SDK and uses Boto3, an AWS SDK for Python:

```bash
pip install "boto3>=1.28.59"
```

With Boto3, an `InvokeModel` request carries whatever `anthropic_version` you write into its body. The Anthropic SDK's default of `2026-10-21` plays no part in those requests.